More reasoning cannot fill a gap in what Claude knows. If a Claude API request asks for a product's stock count and Claude does not have that number, working longer before the answer will not produce it. Better results are also not assured across all requests, since lookups and short labels gain little. Both limits apply to thinking, which adds no facts that Claude lacks.